Planning notes for a long-running subscription newsletter tool include an open item: readers log in with a Claude account once, but the back end will want a fresh proof of identity at some later point. The developer has pencilled this in as something to handle after login finishes.

In Sign in with Claude, that proof is the ID token, which the back end receives from `auth.claude.com` in exchange for a one-time code. An app that will need a new ID token later asks for a refresh token, and the request belongs at the beginning. It changes Step 1, the step in which the back end sends the reader to the authorization endpoint, `https://auth.claude.com/oauth/authorize`.

The developer moves the item to the code that handles the button click. Sign in with Claude is a Beta Service, so its parameters and behavior can change.